A director of research receives a draft that offers one number from one method and nothing else. She needs a standard to point to when she asks for more.

Task 3 (Valuation Analysis) of the initiating-coverage skill, in Anthropic's anthropics/financial-services repository, lists overall valuation quality checks that this draft would fail. At least two valuation methods are required, with a discounted cash flow (DCF) model plus comparable companies as the minimum. The weighting between methods must be explained and appropriate. The valuation has to be given as a low/base/high range, not just a point estimate. Bull, Base and Bear scenarios must be analyzed, sanity checks performed, and all assumptions documented with their rationale. In the workflow's example, DCF carries 50%, trading comps 40% and precedent transactions 10%, each weight with a stated reason.